Dana runs marketing for a small software company, and every launch splits into three jobs: someone writes the copy, someone makes the graphics, and someone pulls the results together afterward. She wants one assistant for all three, but she worries the output will sound and look generic.

Claude can help with each part, provided it has the right inputs. Once it has her brand guidelines and approved wording, it can draft copy and lay out designs in her brand. Once her channel tools are connected, it can build the results readout. The work comes in the format she needs, such as launch graphics, a campaign brief or a results deck. Dana's first step is therefore setup: she gives Claude the guidelines and approved lines, and connects the tools that hold her numbers.